A master's student preparing her first poster has been rationing her questions. She worries that every time she asks Claude to look for a neuron diagram, some allowance shrinks, so she writes one enormous request and hopes it works.

With the BioRender connector in Claude, she can relax about the lookups. Searching is free on all BioRender plans, so she can ask for synapse templates, refine the wording, try again and look through her own BioRender files. The action that does draw on an allowance is drafting. When Claude drafts a new figure through the connector, from a description, a sketch or a template, that draft counts toward her BioRender AI usage. A sensible order for her is to search until she knows which template and layout she wants, and then request the draft.